**Q: `GET /v1/compliance/activities` gives 403 `permission_error`. Key works elsewhere. Why?**

The Compliance API Activity Feed accepts a key with `read:compliance_activities` or `read:org_audit`, and yours has neither. A typical message:

```text
Missing required scopes. Got: ['read:compliance_user_data'] Needed one of: ['read:compliance_activities', 'read:org_audit']
```

Two causes are common. A Compliance Access Key (`sk-ant-api01-...`) may have been created without `read:compliance_activities`. Or a Claude Console Admin API key (`sk-ant-admin01-...`) was created while the Compliance API was not enabled for the organization, in which case it never received the scope.

Compliance Access Key scopes cannot change after creation. Create a new key that includes `read:compliance_activities`, or use a Console Admin API key that carries it.